A research-notes tool built on the Claude API resends each conversation, reasoning included. On certain requests the developer notices that tools and system prompt still hit the prompt cache, while messages from some midpoint onward are reprocessed.

One cause is a dropped thinking block. Thinking blocks hold the model's reasoning from earlier turns, and the API can drop one on a request: for example when it is replayed to a model unable to read it, or through a history-editing-check `drop_block`. The messages cache then changes from that block's position onward. The tools and system caches are intact.

No cache-preserving workaround exists once a block is dropped. What does keep the cache whole is sending thinking blocks that the receiving model can read, passed back unchanged. The tool should therefore store those blocks as returned and replay them without edits.